**After hosting the proof file: logging in from `key.pem`**

Once your domain serves its `mcp-registry-auth` file at `/.well-known/mcp-registry-auth`, what remains is logging in to the official MCP Registry (preview) with the matching private key. Extract it the way DNS login does: `openssl ec` for ECDSA P-384, or `openssl pkey` for Ed25519, which requires OpenSSL 3.0 or later. Only the P-384 variant names its algorithm. Both variants end in `mcp-publisher login http`.

```bash
MY_DOMAIN="example.com"

# ECDSA P-384
PRIVATE_KEY="$(openssl ec -in key.pem -noout -text | grep -A4 "priv:" | tail -n +2 | tr -d ' :\n')"
mcp-publisher login http --algorithm ecdsap384 --domain "${MY_DOMAIN}" --private-key "${PRIVATE_KEY}"

# Ed25519
PRIVATE_KEY="$(openssl pkey -in key.pem -noout -text | grep -A3 "priv:" | tail -n +2 | tr -d ' :\n')"
mcp-publisher login http --domain "${MY_DOMAIN}" --private-key "${PRIVATE_KEY}"
```